With a board meeting approaching, a university's chief of staff must summarize how AI assistants describe the school. Earlier drafts blurred several questions together, and trustees will want to trace each statement to its proof. The AI Visibility - Automations.app plugin in the Claude marketplace includes `ai-visibility-executive-report` for this stage of the work. According to the plugin's listing, the skill prepares an evidence-linked briefing that separates four things: presence, citation, factual accuracy and next actions. For the university, these correspond to whether it appears in answers, whether it is cited, whether the statements about it are correct, and what to do next. Evidence-linked means that the briefing's points are tied to the evidence behind them, which is the traceability that the trustees are after.